A developer at a property management company receives photos of broken appliances and scanned lease agreements from tenants. So far he has been retyping their contents by hand into his prompts to Claude, and he pastes the same building handbook in again every time.

He should work through "Put a file in a request", the first module of the Claude Academy course "Give Claude the right context". Its two lessons line up with his two problems. "Send Claude an image or a PDF" covers passing the photos and scanned leases to Claude as files. "Reuse a file with the Files API" covers using one file again, which is what he needs for the handbook that keeps coming back.